`betas` values passed explicitly on Claude Managed Agents memory store calls needed a swap as of July 2, 2026: `managed-agents-2026-04-01` had to be replaced with `agent-memory-2026-07-22`, not joined by it as a second value. In Python the argument becomes:

```python
betas=["agent-memory-2026-07-22"]
```

The SDKs began sending the new header on all memory store calls in Python 0.116.0, TypeScript 0.110.0, Go 1.56.0, Java 2.48.0, Ruby 1.55.0, PHP 0.36.0, C# 12.35.0, and CLI 1.16.0.